**Q: Fable 5 as advisor in Claude Code: did it come back, and for whom?**

It came back in Claude Code 2.1.232, which offered Fable 5 as an advisor in the `/advisor` command again. The offer applies to organizations with Fable access, so that access is the condition to check first.

There is also a consent step concerning usage credits, and it is handled by a different command from the one where Fable 5 is offered. Usage-credits consent is set up through the model command:

```
/model fable
```